Switching an application to a different Claude model is a good moment to ask which kinds of refusal that model can return and what the code should do for each. Anthropic organizes the answers by value: for every value, its reference names the models that return it and gives the handling. The values in question are those of the refusal category, which accompanies a Claude API refusal.